# Review: an onboarding note written for Claude Code 1.0.x

A team moving to Claude Code 2.0.25 (October 21, 2025) submitted its older onboarding note for review:

```
1. Adjust preferences with: claude config
2. Put allowedTools and ignorePatterns in .claude.json
3. Build automation on the legacy Claude Code SDK entrypoint
4. For diagnostics, run: claude --debug
```

**Line 1 must go.** Version 2.0.0 (September 29, 2025) removed the `claude config` command.

**Line 2 names the wrong file.** Both options were deprecated in `.claude.json`, and version 2.0.8 (October 4, 2025) removed them along with `env` and `todoFeatureEnabled`. That release told users to configure all four in `settings.json`.

**Line 3 is outdated twice over.** The Claude Code SDK was renamed the Claude Agent SDK in 2.0.0. Then 2.0.25 removed the legacy SDK entrypoint and asked developers to migrate to `@anthropic-ai/claude-agent-sdk` for future SDK updates.

**Line 4 needs a remark about where output goes.** Version 1.0.123 (September 23, 2025) migrated `--debug` logging to a file so that it could be tailed and filtered easily. The same release added the SlashCommand tool, through which Claude could invoke the user's slash commands.

**Missing material.** The note says nothing about the everyday features of 2.0.0. New teammates should learn that it brought `/rewind` to undo code changes in a conversation, `/usage` to see plan limits, Ctrl-R to search history and Tab to toggle thinking, a choice that was sticky across sessions. It also delivered a native VS Code extension and the `--agents` flag for adding subagents dynamically.